**`GET /v1/organizations/analytics/artifacts`**

Get Artifact Activity is an endpoint in the Claude platform's beta organization Analytics API. It returns artifact-creation activity for a given day, broken out by MIME type. Claude Code and Cowork artifacts report under `text/html` and are counted from 2026-08-17 onward, so earlier days contain claude.ai chat artifacts only.

```
GET /v1/organizations/analytics/artifacts
```